`SSL_CERT_FILE` decides which route you take to trust a private certificate authority in self-hosted Claude Managed Agents on Docker Compose. If `.env` sets it already, add the certificate to that file. If not:

1. Save the certificate as `ca.pem` beside `docker-compose.yml`.
2. Run `chmod go+r ca.pem`.
3. Uncomment the mount to `/etc/cma-server/ca.pem` in `docker-compose.yml`, and add it to the `cma-server` service's own `volumes:` list if there is one.
4. Set `SSL_CERT_FILE=/etc/cma-server/ca.pem` in `.env`.

Restart the server afterward in either case.